**Q: I'm running the Claude Cookbook notebook that makes up test inputs for a prompt template. Why is there a block of text in `<planning>` tags? I only wanted the values.**

That block is part of the method. In "Generate synthetic test data for your prompt template" (published August 16, 2024, Python SDK, `MODEL_NAME = "claude-sonnet-5-5"`), Claude writes a plan before it fills in the template's variables, the `{{double-brace}}` placeholders. For each variable, the plan works out who would supply it in production and what a realistic value looks like. In the customer support example, a company or developer supplies DOCUMENTS, while a customer types QUESTION. The notebook pulls the plan out of the response text, `result`, separately:

```python
planning_match = re.search(r"<planning>(.*?)</planning>", result, re.DOTALL)
```